`ToolError` (from `anthropic.tools` in the Anthropic Python SDK) reports a failure to the model when a tool in a beta computer toolset driver raises it: the model reads the error's text, and the run continues. Any other exception raised by a tool is handled likewise, apart from `ToolsetUsageError`, which stops the run. Nothing is redacted from the text. An exception's message can carry screen content, a host name or a session token, so keep error text to fixed phrases.

```py
from anthropic.tools import ToolError

raise ToolError("The desktop did not respond.")
```